StoreConnect Agent Skills is a plugin listed in the Claude marketplace at claude.com/marketplace/plugins/storeconnect-agent-skills. It provides portable skills and specialist agents for three kinds of work: building, reviewing and operating. That work applies to StoreConnect storefronts and to StoreConnect point of sale, abbreviated POS. The listing describes the plugin in one line: "Portable skills and specialist agents for building, reviewing, and operating StoreConnect storefronts and point of sale (POS)."